**We changed only the `model` value, and now requests fail with a 400 about role 'system'. The payload is identical. What broke?**

If the message reads `role 'system' is not supported on this model`, your payload has a `{"role": "system", ...}` entry somewhere in `messages`, and the model you switched to doesn't support mid-conversation system messages. On the Claude API that feature, which lets an operator add instructions partway through a conversation, is gated per model. An identical request can therefore succeed on one model and be rejected on another. A beta header isn't the missing piece, because the feature doesn't use one. Either go back to a model that supports these messages, or remove the system-role entries from `messages` for this model.